**Report a problem** is an entry in the command menu of the Claude Code VS Code extension, and it is the menu route for filing a bug. The command menu opens when you click `/` in the prompt box of the chat panel; choosing **Report a problem** from that list brings up the bug report. The entry needs Claude Code v2.1.229 or later. It is absent from the menu when an organization's policy has switched product feedback off.